One protocol test has been red for ten days on the latest stable release of Sam's top-ranked Model Context Protocol (MCP) SDK. A teammate says a single failure is harmless, and Sam wants to know how long it can stay that way.

Under tier relegation in the MCP SDK tier system, an SDK may be moved to a lower tier if existing conformance tests on its latest stable release fail continuously for 4 weeks. For Tier 1 to Tier 2, any failing conformance test is enough. For Tier 2 to Tier 3, more than 20% of conformance tests must fail.

Sam's SDK is Tier 1, so the lone failure counts, and it needs to stop failing on the latest stable release before the 4 weeks are up. Reaching that mark makes relegation possible, and the SDK Working Group decides each case.